An office desktop in the afternoon, a personal laptop in the evening: that is how a developer at a wedding-photography platform usually splits her work. Today she is connecting an AWS account to Anthropic and expects to pick up on the laptop wherever she leaves off.

Anthropic's Verification Portal keeps the progress of a cloud account link within two limits. The first is timing. The portal saves the attempt from the moment she clicks **I've granted access**, which she does when the setup in the cloud account has finished. The second is place. The attempt is saved only in the browser where she clicked.

The laptop's browser won't have the saved attempt. She should return to the desktop browser for the remaining steps: saying what the account is used for if the portal asks, clicking **Verify**, following any further prompts, and clicking **Done**.